A medical coding student named Devon is practicing on a sample clinic note. The note says what was wrong with the patient and also what was done during the visit, and Devon wonders whether a single tool handles both halves.

In the Claude for Healthcare plugin (GitHub repository anthropics/healthcare), two sibling skills split that work. The `procedure-coding` skill takes what was done and assigns CPT and HCPCS Level II procedure codes from encounter documentation. The `icd10-cm` skill handles the diagnosis side, turning clinical notes into claim-ready ICD-10-CM diagnosis codes through the ICD-10 connector.

Both arrive in the same plugin, so Devon installs once and uses `icd10-cm` for the condition and `procedure-coding` for the services. The plugin is experimental and not validated for clinical use, and it should not drive patient-care or coverage decisions without qualified human review.